A fitness analytics product lets coaches ask questions about workout data, and the model runs calculations to answer them. The integration dates from Claude Haiku 3.5. Its developer is now switching to Claude Haiku 5.5 and wants to know whether the part that runs code can stay as it is.

That part is the code execution tool, which lets the model run code, and it has dated versions. Claude Haiku 5.5 accepts `code_execution_20250825` and later versions. The product's requests still name `code_execution_20250522`, the Python-only version, which predates that range.

As part of the migration, the developer finds every Messages API request that declares `code_execution_20250522` and moves it to `code_execution_20250825` or a later version. Requests that already use one of those newer versions have a tool version that Claude Haiku 5.5 accepts.